Spend caps in Linked billing (Claude Platform OAuth, beta) are the customer's own means of stopping usage at an amount. The cap that a customer's first Claude organization had for your app stays behind when the customer moves. After you unlink the customer and link them again through another organization, that earlier cap doesn't carry over, even though the customer's user profile in your organization is the same one as before.